**Q: I pulled a pending proposal from the OpenShell gateway, fed it to the prover, and got "unsupported". What's going on?**

This matches an issue that the openshell-policy project in anthropics/claude-quickstarts found in NVIDIA OpenShell 0.1.2. It called `GetDraftPolicy` for a sandbox with a pending proposal, converted the `candidate_effective_policy` to YAML, and ran `openshell-prover check` against a boundary, the policy that sets the most access allowed.

Every endpoint in the gateway's policies, including the proposal's rule, carried both `port: 443` and `ports: [443]`. The prover answered `unsupported` with this message:

```
candidate policy rule '<name>' has no unambiguous host and port
```

As a result, every proposal was unprovable.